**Which call does the test outcome belong to?**

Rafael's Python agent for a ticket-resale site has finished its slow test run, and he isn't sure which ID the outcome belongs under. With async tools on the Claude API, it reuses the original call's `tool_use_id`. Here `toolu_01` gets two results: a running one first, then a final one without `status`, sent alongside the answer to the `wait` call `toolu_02`.

```python
client = anthropic.Anthropic()

response = client.messages.create(
    model="claude-opus-5-6",
    max_tokens=1024,
    tools=[
        {
            "name": "run_tests",
            "description": "Run the test suite of one package. A run takes minutes.",
            "input_schema": {
                "type": "object",
                "properties": {"package": {"type": "string"}},
                "required": ["package"],
            },
        },
        {"type": "wait_20261101", "name": "wait"},
    ],
    messages=[
        {"role": "user",
         "content": "Run the tests of the api package and tell me what failed."},
        {"role": "assistant", "content": [
            {"type": "tool_use", "id": "toolu_01", "name": "run_tests",
             "input": {"package": "api"}},
        ]},
        {"role": "user", "content": [
            {"type": "tool_result", "tool_use_id": "toolu_01",
             "content": "Started job 12. The tests are still running.",
             "status": "running"},
        ]},
        {"role": "assistant", "content": [
            {"type": "text", "text": "The tests are running."},
            {"type": "tool_use", "id": "toolu_02", "name": "wait", "input": {}},
        ]},
        {"role": "user", "content": [
            {"type": "tool_result", "tool_use_id": "toolu_02",
             "content": "A result arrived."},
            {"type": "tool_result", "tool_use_id": "toolu_01",
             "content": "227 passed, 1 failed: test_login"},
        ]},
    ],
)
```

His loop builds this history one request at a time, keeping both tools in every request.